**What Message Batches are suited for**

Message Batches, a way of sending many requests to the Claude API in one group, fit apps that send Claude hundreds of requests and don't need the replies right away. Typical jobs are summarizing a large set of documents, labeling data, and testing a prompt against hundreds of examples. They are the wrong choice when a person is waiting for the answer. A customer in a chat window should be served with a standard request, because a batch can take up to 24 hours.